**Why a rare ID outweighs a common word**

An incident ID such as "INC-2023-Q4-011" that shows up perhaps once in a document collection counts for more in a search than a word like "a" that shows up perhaps 5 times. The rule is that lower frequency across all documents means a higher importance score for a query term. Counting frequency and assigning these weights are the second and third steps of BM25 (Best Match 25), the lexical search algorithm covered in Claude Academy's "Building with the Claude API" course.